Customers of a moving company list their belongings room by room in a long chat with Claude. To shrink requests, the developer plans to retain the reasoning from the first room and the latest room and to delete what lies between. Where several pieces of reasoning came back together, the plan keeps only the longest.

The Claude API's rules for thinking blocks rule out both ideas. Leaving out earlier turns' thinking is allowed outside a tool loop, meaning not while tool results are being returned for a turn in progress. Even then, a block that sits between two blocks being kept can't be removed. And editing, reordering or dropping part of a run of consecutive blocks returns a 400 error.

A workable trim removes whole turns' thinking from the oldest turn onward, with no gaps. Sending everything is the recommended route, since the API bills only the blocks that it keeps.